A customer operations lead at a furniture retailer has years of service records and wants an assistant to look at all of them, not a sample that she pastes into a chat window. She already works with Claude and wonders whether anything on the Claude marketplace handles that scale.

Rippit is a plugin listed on the Claude marketplace for this kind of job. Its purpose is to give Claude a data platform to work on: a place to load large datasets, store them, and run bulk AI analysis over them. The listing sums it up as "Load, store and run bulk AI analysis on large datasets, with every row read." She can add it from the Rippit page in the marketplace, which offers an "Add to Claude" option, and then load her records into Rippit for Claude to analyze.